**Porting my Claude desktop driver from Python to TypeScript. Is the keyboard typing method still `type`?**

It gains an underscore. In the TypeScript SDK's beta computer toolset, a subclass of `BetaAbstractComputerToolset20260801` implements the `type` tool with a method named `type_`. Its input is a `BetaComputerTypeInput`, and the text to enter is in `input.text`. The `key` method keeps its plain name. It receives a `BetaComputerKeyInput`, presses `input.text`, and honors an optional repeat count that you can default to one:

```typescript
protected override async type_(
  ctx: BetaToolsetCallContext,
  input: BetaComputerTypeInput
): Promise<void> {
  await this.display.type(input.text);
}

protected override async key(
  ctx: BetaToolsetCallContext,
  input: BetaComputerKeyInput
): Promise<void> {
  await this.display.press(input.text, input.repeat ?? 1);
}
```

The `display` object is your own wrapper that sends keystrokes to the desktop.